Getting an owner's real product photo into a Canva template's image slot requires the photo's `asset.id`, which is read from the response once the upload has finished. The sequence begins with `POST /v1/asset-uploads`, continues with repeated calls to `GET /v1/asset-uploads/{job_id}` until `status == "success"`, and ends with that exact `asset.id` going into the autofill image field. This procedure appears in the gotchas file of social-content-engine, a skill in the small-business plugin that Anthropic publishes in its anthropics/knowledge-work-plugins repository on GitHub.